When a calendar event carries an offset of -04:00 but its `timeZone` field reads America/Los_Angeles, the offset decides the real hour and the label is dismissed as an artifact. The offset also outranks the wall-clock digits, because it is the unambiguous signal. That order of trust is laid down in `shared/chain-seams.md`, the chain-seams guide of Anthropic's Small Business plugin.